**Decision guide: access, numbers or spend in DV360**

This guide matches three kinds of question about Google Display & Video 360 (DV360) to skills in Display & Video 360 Skills - Automations.app, a plugin listed in the Claude marketplace. The scope given for each skill follows the plugin's listing.

*Is the question about who can see or approve something?* Choose `dv360-account-access`. User roles, report permissions, approval boundaries, advertiser IDs and account access in general all fall within its audit.

*Is the question about DV360 performance compared with another report?* Choose `dv360-attribution-reconciliation`. It reconciles DV360 performance with four kinds of report: Floodlight, Campaign Manager 360, commerce or analytics.

*Is the question about how a budget is pacing?* Choose `dv360-budget-pacing`. It diagnoses budget pacing at two levels, the insertion order and the line item, and it does so with a flight-aware spend forecast.

A question that mentions reports can belong to either of the first two skills. When the issue is permission to a report, it belongs to the account audit. When the issue is reconciling a report with DV360 performance, it belongs to attribution reconciliation.

| Skill | Action | Object |
|---|---|---|
| `dv360-account-access` | Audit | Access, roles, advertiser IDs, report permissions, approval boundaries |
| `dv360-attribution-reconciliation` | Reconcile | DV360 performance with Floodlight, Campaign Manager 360, commerce or analytics reports |
| `dv360-budget-pacing` | Diagnose | Insertion-order and line-item budget pacing |